# Decision Guide: Is the Legal Productivity Plugin Ready to Rely On?

Anthropic's Legal Productivity Plugin assists in-house legal teams. Four questions help a team judge whether its setup is complete and how the output may be used.

**Is the task one that the plugin covers?** It automates contract review, NDA (non-disclosure agreement) triage, compliance workflows, legal briefings and templated responses. An organization can configure each of these to its own playbook, meaning its standard negotiating positions, and to its risk tolerances.

**Has the quick start been finished?** There are three steps. The plugin is installed, the playbook is configured in a local settings file, and existing tools are connected via MCP (Model Context Protocol).

**Which legal system governs the team's work?** The default playbook examples reflect U.S. legal positions and the jurisdictions of Delaware, New York and California. For a team operating under a different system, with the EU, UK, Netherlands and Australia given as examples, customization is mandatory before the analysis is relied on. Such a team must adapt the playbook in `.claude/legal.local.md` to local legal requirements, standard contract terms and compliance obligations. The example template offers a format for this work: each clause has a standard or preferred position and an escalation trigger, and most clauses also have an acceptable range or alternative.

**Who will check the result?** According to its disclaimer, the plugin assists with legal workflows and does not provide legal advice. Qualified legal professionals should always verify its conclusions, and AI-generated analysis should pass through review by licensed attorneys before a legal decision depends on it.